Elena reviews architecture proposals for an e-commerce platform, and she wants a short test for any request to divide one AI assistant into several. Anthropic's article "Building multi-agent systems: When and how to use them" supplies one. After building multi-agent systems and working with teams deploying them in production, Anthropic identified three situations where multiple agents consistently outperform a single agent:

1. Context pollution degrades performance, meaning information from one subtask clutters the context needed for another.
2. Tasks can run in parallel because the subtasks are independent.
3. Specialization improves tool selection or task focus, as when specialized tools and prompts would conflict inside one agent.

Outside these situations, Anthropic says, the coordination costs typically exceed the benefits. Elena can ask each proposer to name which of the three applies, and question any proposal that names none.